Counting a file as unlabeled because the Compliance API returned no Microsoft Purview label data for it can be wrong. The file may carry a sensitivity label, and checking the Activity Feed might reveal it. Project files are the predictable case, since file metadata and chat messages never populate label data for them. Other gaps arise when the upload predates labels being on, when the organization isn't one that gets labels, or from how the file was added. Each of these appears as a missing or `null` `purview_sensitivity_labels` field (beta, Claude Enterprise), meaning Anthropic recorded no answer.